When the Claude API rejects `"between_tools"`, read past the words "not supported for this model." If the 400 error goes on to recommend `"thinking.type.adaptive"` and setting `"output_config.effort"` to `"low"`, no other off value will work, as the model thinks on every request. Low effort minimizes the thinking but does not turn it off. One model that responds this way is Claude Sonnet 5.6, unlike Claude Sonnet 5.5, the only model that accepts `"between_tools"`.